**When is a generate-and-critique loop actually worth it?**

The Claude Cookbook's evaluator-optimizer workflow (December 2024), where one LLM call produces an answer and another grades it and gives feedback in a loop, is particularly effective under two conditions. First, the task has clear evaluation criteria, so the evaluating call has something definite to check against. Second, the task gains value from iterative refinement, meaning that repeated passes over the answer pay off. The recipe's coding example shows both. Its evaluator checks code correctness, time complexity, and style and best practices, and the code it reviews gets revised after feedback. Check your own task against those two conditions before you build the loop.